`component`, `error_type`, `tool_error_type`, `exception.type`, `error_code`, and `http_status` are attributes that a Claude for M365 diagnostic log record can carry, in addition to the resource attributes, when the add-in reports a warning or error to a custom OpenTelemetry collector. `component` names the part of the add-in that logged the record. `error_type` is the add-in's error category, and `tool_error_type` is a tool's failure class. `exception.type` is the error's name, usually its class name. `error_code` comes from Office or from the failed request, and `http_status` is a failed HTTP request's status, each present when there is one.